**Searched the Anthropic Rust SDK top to bottom for the tool runner and came up empty. Is it hiding under another name?**

You haven't missed it. The Rust SDK doesn't include a tool runner. That helper, a beta feature that runs tools when Claude calls them and manages the request/response cycle, ships in the Python, TypeScript, C#, Go, Java, PHP and Ruby SDKs.

In Rust, use the manual loop. Your own code does the jobs the runner would otherwise do: it checks whether Claude requested a tool, runs that tool, sends the result back, and keeps track of the conversation until Claude replies without a tool use. The manual loop is also the recommended approach in any language when you need human-in-the-loop approval, custom logging or conditional execution.